**One key or two for a read-then-delete workflow?**

*Our tool looks up chats through the Claude Compliance API and then deletes some of them. I've always put all the permissions a service needs on a single credential. Same here?*

Use two Compliance Access Keys with separate scopes. Put `read:compliance_user_data` on one key for the lookups, and put `delete:compliance_user_data` on another for the deletions.

The split limits the damage from a leak. If the read key is exposed, whoever holds it cannot delete data, because that key was never granted the delete scope. A combined key would hand over both abilities at once, and deletions of chats, files, projects and code artifacts made with the delete scope are permanent.